**A teammate says "dynamic workflows" is a Claude Code thing, but I saw the term in a Managed Agents config. Who's right?**

You both are: two separate features share the name. Claude Code has its own dynamic workflows, which go through its `Workflow` tool. Claude Managed Agents (beta) has dynamic workflows as a setting on the agent you create through the API, placed in the top-level `multiagent` field:

```json
{"type": "multiagent_20261001", "workflows": {"type": "enabled"}}
```

With that setting, the managed agent can write a program that runs many agents in phases, and the server executes it in the background as a workflow run. When your code builds a managed agent, this field is the one to configure. It needs a session budget, since every agent in a run uses tokens, and Amazon Bedrock doesn't accept the type.